Seeing `signed in` beside `login.microsoftonline.com` in Claude Code confirms that a developer finished in-app Entra ID sign-in for Microsoft Foundry under the organization's Enterprise Admin Console settings. The developer's Microsoft Entra ID account is displayed as well if the access token from Microsoft names it. To see these values, the developer runs `/status` in Claude Code and reads the row called **Microsoft Foundry sign-in**.